**Matching Claude Desktop's SSH fields to your terminal login**

The way you log in from a terminal tells you what a Claude Desktop SSH connection's settings should contain. Any key file you supply with `-i` goes in **SSH key (optional)**. The `user@hostname` or `~/.ssh/config` name that follows `ssh` goes in **SSH host**. Making these two fields match is the fix when a remote machine refuses the login and Desktop reports `Check your username and SSH key for <host>` (with the machine's name in place of `<host>`) or `SSH key not accepted`.